A customer-managed key (CMEK) is an encryption key that you hold in AWS KMS, Google Cloud KMS, or Azure Key Vault and attach to a Claude Platform workspace, for example through Enterprise Frontier Safeguards (in beta). The workspace can lose use of that key in two ways: the key is revoked or disabled, or the key management service can't be reached. Either event allows requests to keep succeeding for up to an hour, after which requests to the workspace fail. For revocation or disabling, this timing applies if the key has taken effect on the workspace.